**Why do I see "Anthropic managed" and "Google managed" for Claude on Google Cloud? For a vision project, is the difference just branding?**

They are separate offerings with different image support.

Claude Models on Google Cloud (Anthropic managed) has the same vision availability as the Claude API. It covers both the Messages API and Claude Managed Agents, for all models, with no platform-specific source or size restriction noted.

Claude Models on Google Cloud (Google managed) also covers all models, but it lists vision for the Messages API only. It accepts base64 image sources exclusively, so no URLs or Files API `file_id` references, and its request size limit is lower than the Claude API's.

Choose the Anthropic managed offering if your project needs Managed Agents or wants to avoid the base64-only rule.